The Claude API, Amazon Bedrock (bedrock-runtime), Claude Platform on AWS, Claude Models on Google Cloud (both Anthropic managed and Google managed) and Microsoft Foundry (hosted on Anthropic) share one model list for turning off thinking through the Messages API. It covers Claude Opus 4.8, Opus 4.7, Opus 4.6, Opus 4.5, Sonnet 5, Sonnet 4.6 and Haiku 4.5. Three more models qualify at `high` effort or lower only: Claude Opus 5 and Claude Haiku 5.5 with `thinking.type` set to `disabled`, and Claude Sonnet 5.5 with `between_tools`.